An administrator troubleshooting a sandbox that failed to start in a local Claude Desktop Code session has two paths, and the wording of the Claude Code notice decides which one applies. Sometimes the notice names a problem to repair on the device itself, such as Linux packages that are missing; such a notice ends with `Cause:`. Otherwise the first step belongs to the user, who opens a fresh session. If the warning reappears, the user passes along the error printed by the failed command above it. The notice exists in Claude Desktop 18.19841.1 and later on macOS and Linux.